**Minimum request changes to get progress update text from the Claude Messages API?**

Two changes. First, give the `display` field inside `thinking` the value `"updates"`. Second, include the `thinking-display-updates-2026-08-18` beta, because this display setting is still in beta. The beta goes on each request, so an agent loop sends it on every call rather than only the first. In the Python SDK, these are the two arguments to pass to `client.beta.messages.create`:

```python
thinking={"type": "adaptive", "display": "updates"},
betas=["thinking-display-updates-2026-08-18"],
```

Progress updates are the brief notes, on findings and next steps, that a supported model such as `claude-opus-5-5` writes between tool calls. With both arguments in place, their text arrives in thinking blocks that your app can show.